`chat_loop` is the interactive terminal method of the Rust client in the Model Context Protocol (MCP) "Build an MCP client" tutorial. It prints a `Query: ` prompt and keeps accepting queries until the user types `quit`, matched without regard to case, or closes standard input. Closed input is detected when `read_line` returns 0. An empty query is skipped and the prompt appears again.

```rust
print!("\nQuery: ");
std::io::Write::flush(&mut std::io::stdout())?;

input.clear();
if stdin.read_line(&mut input).await? == 0 {
    break; // EOF
}

let query = input.trim();
if query.eq_ignore_ascii_case("quit") {
    break;
}
if query.is_empty() {
    continue;
}
```